`roles/claude.admin` on the project is the only one of the three predefined IAM roles in Claude Models on Google Cloud (Anthropic managed) that lets a person open the Claude Console, which is the fourth and last setup step. An IAM role that allows this is one of three access requirements for setup. The other two are permission to purchase in Google Cloud Marketplace on the billing account and permission to enable services on the project.